**Q: Preview routing in our Claude for Government tenant portal shows a warning for an address I tried. I don't remember seeing that before. What does it mean?**

It may be the warning that Claude for Government release 2026.12.11.1 added to **Preview routing** on the tenant portal's **Identity and access** page. That warning appears when an address has no active synced user for provisioning rules to match. It points to the address and the state of its synced user: the provisioning rules have no active synced user to match for it. Check whether the address you tried belongs to a user who is both synced and active.